A chief operating officer at a furniture manufacturer is asked to approve time for AI training, and he wants to know what would look different in daily work if it succeeded.

One account comes from Anthropic, which described its own workforce in an August 20, 2026 post about Claude Academy, its educational resource for learning to use AI. Anthropic said that when its employees become AI fluent, it sees three things. They form teams flexibly around real problems, they take on projects with expanded scope, and they learn from company experts at scale. The company added that, for Anthropic, "AI fluency is the foundation required to have impact." These are Anthropic's observations about its own employees, so the executive can treat them as one company's experience and watch for the same three signs among his staff.